**Someone told me to check `truncated` and `exception` on Claude API responses. Neither shows up in what I get back. Are they behind a flag?**

The advice is out of date. `exception` and `truncated` were legacy response values, and Claude API version `2023-06-01` removed both of them. That version followed `2023-01-01`, the initial release, so the tip you received describes the earliest version of the API.

The version your request uses is set by the `anthropic-version` request header, which Anthropic's client SDK fills in for you if you use it. Don't write logic for `2023-06-01` that depends on either value. For new work, Anthropic recommends the latest version whenever possible, and the newest one is `2026-10-21`.